The founder of a mid-sized payroll software company already knows the names and revenues of her rivals. What she lacks is an account of why some are pulling ahead. The `sector-overview` skill in the market-researcher plugin of Anthropic's anthropics/financial-services repository addresses this under Competitive Dynamics, part of its competitive landscape step. It asks three questions. How do companies compete, whether on price, product, service or distribution? Who is gaining or losing share, and why? What disruption risk comes from new entrants or adjacent players? The second question goes directly at her concern, since it asks for reasons as well as the direction of share. The third widens the view to companies in neighboring markets that do not yet appear on her list of competitors.